**Languages in Claude's multilingual performance table**

The multilingual performance table for Claude has 15 rows: English, Spanish, Portuguese (Brazil), Italian, French, Indonesian, German, Arabic, Chinese (Simplified), Korean, Japanese, Hindi, Bengali, Swahili and Yoruba. It records benchmark results and does not mark the limit of what Claude can handle, since Claude is capable in many more languages. Anthropic advises developers to test with whichever languages matter to their own use case.